**Reaching a host other than github.com from a cloud session**

Naming the host with `--hostname`, or passing a full URL, is the way to target something other than github.com in a Claude Code cloud session. Setting that host through `GH_HOST` or `GH_REPO` started being refused on October 5, 2026, with release 2.1.290, and requests going to other hosts were noted on stderr. These rules applied to the built-in `gh api`.